**Customer use** is the answer in Anthropic's Verification Portal for an account behind a product or service that people outside your business use. The label applies even if the product is free, and even if your end users can't prompt the model. The portal can ask for this classification when you link an AWS account or a Google Cloud project, with **Internal use** as the other option.